Explaining why a prior authorization request was denied takes one token in a custom letter template. That token expands into a formatted list in which specific reasons for the denial are given with explanations. It is written `[DENIAL_REASONS]`, it is for denial letters only, and it is the only placeholder that the Prior Authorization Review skill (anthropics/healthcare repository) sets aside for that letter type.